**`external_storage.delete`: eligible statuses and response**

`client.beta.organization.external_storage.delete` in the Anthropic Python SDK removes an External Storage, Anthropic's record of a Google Cloud Storage bucket for customer-owned storage in Enterprise Frontier Safeguards (beta). It works on a record that no workspace has ever used, whose status is `pending_configuration` or `available`. Deletion happens at once, and the response includes the `id`.

```python
import anthropic

client = anthropic.Anthropic()

deleted = client.beta.organization.external_storage.delete(
    "estrg_01SDCCSbTxrXDpWc1phhtcfK"
)

print(f"id: {deleted.id}")
```

The Claude Console counterpart is **Delete** in the row menu under **Storage destinations**, for a destination showing **Needs setup** or **Ready**.